**Q: I was planning on stereo L16 from the Zoom `@zoom/rtms` SDK, passing `sampleRate: 48000`. Any problem?**

There are two. First, stereo is available only with the OPUS codec (`codec: 4`), according to the partner-built Zoom plugin's RTMS SDK Quickstart, so L16 audio has to be mono. The `channel` field is 1 for Mono and 2 for Stereo.

Second, the listed `sampleRate` options are codes rather than values in hertz: 0 is 8kHz, 1 is 16kHz, 2 is 32kHz and 3 is 48kHz. For 48kHz stereo, put `codec: 4`, `sampleRate: 3` and `channel: 2` in your `client.setAudioParams` call. To keep L16 (`codec: 1`), use `channel: 1`.